`managed` is the Claude Enterprise organization role whose permissions come from the custom roles attached to the member's groups. For that reason, an Enterprise Admin API key must hold `write:rbac_groups` as well as `write:members` before it can assign the role. The Python SDK call below changes a member's role and needs both scopes:

```python
client = anthropic.Anthropic()

user = client.organization.users.update("user_01AbCdEfGhIjKlMnOpQrSt", role="managed")
```